Why did one matter get a status email to outside counsel (OC) while another did not? Included matters appear in a "Drafted for" table showing the OC lead, the last-updated date, and a reason: stale, upcoming deadline, `--all` or `--slug`. Excluded ones appear under "Skipped":

```markdown
| Matter | Reason |
|---|---|
| [slug] | recent update (last touched [date]) |
| [slug] | no OC email in log — update with `/matter-update [slug]` |
```

Both tables belong to the run summary of the `/oc-status` skill in litigation-legal, a plugin in Anthropic's claude-for-legal GitHub repository.